"No clinic seed documents match this issue — proceeding straight to primary sources" is the message that Claude is instructed to give a law clinic student when nothing among the supervising attorney's uploaded files, known as seed documents, fits the research question. Inventing a match is ruled out, and the absence has to be stated plainly. The rule belongs to the `research-start` skill of the legal-clinic plugin in Anthropic's claude-for-legal repository.